SEP-2596 (created 2026-04-17) grandfathered two Model Context Protocol (MCP) features that the specification already described as deprecated: the HTTP+SSE transport and the `includeContext` values `"thisServer"` and `"allServers"`. Both were classified as Deprecated without the deprecation-SEP requirements being applied retroactively, which gave "deprecated" and "soft-deprecated" a single defined meaning. The exemption covers only features described as deprecated on the date the SEP reached Final. Every later deprecation follows the full procedure.